**Where did the helpers go?**

Hiro, a bootcamp student, asked Claude to start three helpers on his capstone project. No new windows opened, and he suspects that nothing happened.

He had enabled agent teams in Claude Code, the experimental feature switched on with `CLAUDE_CODE_EXPERIMENTAL_AGENT_TEAMS=1`, in which a lead session coordinates other Claude Code instances called teammates. In in-process mode, teammates show up in the agent panel, which sits below the prompt input. Hiro looks there first. The up and down arrow keys select a teammate, and pressing Enter opens it for viewing. The same keys let him check a teammate's output if it stops after an error. These steps apply to in-process mode; in split-pane mode he would switch to the teammate's pane instead.